**Direct calls, calls from code, or both**

On the Claude API, a model that supports programmatic tool calling, such as `claude-opus-5-6`, can use a tool in the traditional direct way or from a script running in the code execution container. Tools that say nothing about this are treated as direct. To steer Claude toward calling a tool only from code, set `allowed_callers` to `["code_execution_20260120"]`. Writing `["direct"]` states the default explicitly, and listing both strings permits either route. Calls from code need code execution tool version `code_execution_20260120` or later.

```json
"allowed_callers": ["direct", "code_execution_20260120"]
```